A training company oversees several Zoom sub accounts, one per regional branch. Its head-office engineer wants to schedule, edit and cancel the branches' webinars from one dashboard.

The permission to look at is `webinar:master`. In the reference of Zoom's classic OAuth scopes (named permissions an app requests) that ships with the Zoom plugin in anthropics/knowledge-work-plugins, it is described as "View and manage sub account's user webinars". For the core work it lists Create a webinar, Get a webinar, List webinars, Update a webinar, Delete a webinar and Update webinar status. It also has Get webinar's token, Create a webinar template, List webinar templates, Create webinar's invite links, Get webinar tracking sources and List past webinar instances. The words "sub account's" set it apart from `webinar:write`, which is described as "View and manage your webinars".